**Decision guide: which Claude Files API call fits the need in TypeScript?**

A developer working with stored files in the Claude Files API chooses among four `client.files` methods in the Anthropic TypeScript SDK: `list`, `retrieveMetadata`, `download` and `delete`. They need SDK 0.119.0 or later and no beta header. A file ID is the string that identifies one stored file, and the choice turns on whether that ID is known and on what the code wants from the file.

**The ID is unknown.** Enumerate the files with `client.files.list()`. It is the only one of the four that is called without a file ID.

**The ID is known, and the name or size is wanted.** Ask for metadata. The result includes `filename` and `size_bytes`, so the content does not have to be fetched to learn them.

```typescript
const meta = await client.files.retrieveMetadata("file_011CNha8iCJcU1wXNR6q4V8w");
console.log(meta.filename, meta.size_bytes);
```

**The content itself is wanted.** Use `download`. What comes back is a response object, and `await response.arrayBuffer()` extracts the bytes, which can then go to disk.

```typescript
const response = await client.files.download("file_011CNha8iCJcU1wXNR6q4V8w");
const content = Buffer.from(await response.arrayBuffer());
await fs.promises.writeFile("output.txt", content);
```

**The file is no longer needed.** Remove it by ID. Without this call, the file remains until its expiry, if one was set at upload.

```typescript
await client.files.delete("file_011CNha8iCJcU1wXNR6q4V8w");
```

These snippets assume `const client = new Anthropic();`, with `Anthropic` imported from `@anthropic-ai/sdk` and `fs` imported from `"fs"`.